Admins of a Claude Enterprise organization don't have to assign every person an individual spend limit. Someone who has no per-user override picks up a limit from a broader level: the organization-wide default, their seat tier, or their group where the organization uses group-based limits. Whatever value results from resolving these scope levels is applied to that member's spend. The Spend Limits API calls this resolved value the member's effective spend limit.